**Three Groups of Akil Tools Compared**

Akil — New York City is a plugin in the Claude marketplace that gives Claude access to New York City public records through named tools. Sorting some of those tools by subject makes them easier to remember.

| Group | Tools include |
|---|---|
| Budgets and spending | `akil_budget_changes`, `akil_budget_comparison`, `akil_budget_measures`, `akil_budget_proposal`, `akil_capital_projects`, `akil_borough_president_funding` |
| Agencies, oversight and campaigns | `akil_311_complaints`, `akil_agency_rules`, `akil_agency_staffing`, `akil_audit_history`, `akil_bp_ulurp_recommendations`, `akil_campaign_finance`, `akil_campaign_bundlers` |
| Boundaries and businesses | `akil_boundary_facts`, `akil_boundary_shape`, `akil_boundary_activity_summary`, `akil_business_licenses`, `akil_business_location_context`, `akil_alcohol_proximity_summary` |

The names fall into families. Four tools in the first group share the stem `akil_budget_`, followed by changes, comparison, measures, or proposal. In the second group, `akil_agency_` begins two names, one for rules and one for staffing, and `akil_campaign_` begins two more, for finance and for bundlers. The third group has three `akil_boundary_` tools and two `akil_business_` tools, plus the alcohol proximity summary.

Although the subjects differ, the same conditions hold for every group, since they apply to Akil as a whole. Akil reads public records and offers no write access to them. New York City is the focus of its coverage. Official agency determinations are outside its role, so output from a tool such as `akil_agency_rules` or `akil_business_licenses` is not an agency's decision.